Someone who wants to turn their metrics into a story or a narrated video can have Claude help with the draft, then review it themselves before sharing it. Anthropic announced this drafting help in the Claude changelog as part of a general availability release. It belongs to Claude Data, Anthropic's renamed Claude Dashboards product, where it is listed among the new features as data stories.